The session list and the timeline minimap are two parts of the Console session viewer for Claude Managed Agents, which is open to Developers and Admins only. For each session, the list gives the ID, name, status, agent, tokens in/out and cost. You can filter it by status or by created, and search it by ID. The timeline minimap draws one lane per thread in multiagent sessions.